A payments-dashboard team noticed its test-fixing agent making commits that nobody could explain. The commits stopped after the team froze it, and one engineer proposes switching it back on, though `kubectl` still shows a pod from one of the odd sessions.

That pod has to go first. On a self-hosted Claude Managed Agents server, a pause can't stop a compromised sandbox, the container or pod where a session's commands run. A sandbox still running at the moment of the unpause can regain its Git access and its gateway access.

The status `paused` reflects only what the server recorded about the agent's own sessions. A sandbox can outlast it when its session is terminated, archived, or deleted, when its worker lost contact with the server, or when someone force-stopped its work item. The engineer checks which containers or pods remain, stops each suspect sandbox, and then sends the unpause request.